**The submit-button form of the Claude button**

A `<button type="submit" class="claude-button">` replaces the `<a>` element when the back-end route behind a Claude button needs a form submission, such as a `POST`. It carries the same logo and words, takes the same styles, and sits in a form whose action is the route:

```html
<form action="/auth/claude" method="post">
  <button type="submit" class="claude-button">
    <!-- logo SVG, omitted here -->
    Continue with Claude
  </button>
</form>
```

A Content Security Policy with a `form-action` directive must include `https://auth.claude.com`, because the route redirects there. Claude Platform OAuth is in beta and can change.